The Claude Fable family has three versions served on the Claude API, each with its own model ID. `claude-fable-5-2` is Claude Fable 5.2, the version preferred for new work and the one that plain "fable" resolves to. `claude-fable-5-1` is Claude Fable 5.1, the previous version. `claude-fable-5` is Claude Fable 5, the older version. Fable 5.1 and Fable 5 are still served, so a user who names either one can be given that exact ID.